A data analyst is building a monthly chart that groups defect reports by whether the problem was new or had returned after a fix. He needs the exact categories before writing his query.

In the claude-for-manufacturing plugin, the nonconformance report (NCR) contract supplies them through a required enum named `recurrence`. It takes four values:

- `first_occurrence`
- `recurrence_prior_capa_held`
- `recurrence_prior_capa_failed`
- `no_searchable_history`

CAPA stands for corrective and preventive action, the fix made after an earlier problem. The two middle values separate a recurrence where the prior CAPA held from one where it failed. The contract keeps the last value distinct from `first_occurrence` on purpose, so his chart needs four groups rather than three. Because the field is required, every NCR that `ncr-writeup` emits for `root-cause-capa` carries one of these values.